Priya manages a customer support team and has built a set of reply guidelines in Claude. She wants any agent to find it without asking her, yet she hesitates, because she also has rough brainstorming conversations there and assumes everyone would be able to read them.

A public Claude project fits her goal. On a Team or Enterprise plan, with public projects enabled for the organization, any other member can find a public project by browsing or searching the Team tab in the Projects section. They can then use it to start a chat.

Opening up the project does not open up her conversations. Even when a Claude project is public, Priya's chats within it stay private and inaccessible to other members of her organization unless she manually shares them.